No application code exists yet for a public library's reading-list recommender, but its ECS task role and the Anthropic-side setup are finished. The engineer wants to try the sign-in from a shell before writing anything.

Workload Identity Federation (WIF) exchanges an AWS-signed token for a Claude API access token, and the exchange can be run by hand from inside the workload. The first command gets a token from AWS STS, and the second posts it to the token endpoint:

```bash
JWT=$(aws sts get-web-identity-token \
  --region us-east-1 \
  --audience "https://api.anthropic.com" \
  --signing-algorithm RS256 \
  --duration-seconds 300 \
  --query WebIdentityToken --output text)

curl -sS https://api.anthropic.com/v1/oauth/token \
  -H "content-type: application/json" \
  -d @- <<JSON
{
  "grant_type": "urn:ietf:params:oauth:grant-type:jwt-bearer",
  "assertion": "$JWT",
  "federation_rule_id": "fdrl_...",
  "organization_id": "00000000-0000-0000-0000-000000000000",
  "service_account_id": "svac_...",
  "workspace_id": "wrkspc_..."
}
JSON
```

The token travels in `assertion`, and the four placeholder IDs are replaced with real ones. A working setup returns an `access_token` and an `expires_in` value.